**The `.env` file for a Zoom Chatbot API app**

The Chatbot API `.env` file configures a bot-level Zoom app. In the Zoom plugin's team-chat environment setup guide (anthropics/knowledge-work-plugins), it contains the client ID and secret, `ZOOM_BOT_JID` for the bot's identifier, `ZOOM_VERIFICATION_TOKEN` for the webhook secret token, `ZOOM_ACCOUNT_ID`, and `PORT=4000`.

```bash
# .env file
ZOOM_CLIENT_ID=your_client_id_here
ZOOM_CLIENT_SECRET=your_client_secret_here
ZOOM_BOT_JID=v1abc123xyz@xmpp.zoom.us
ZOOM_VERIFICATION_TOKEN=your_webhook_secret_token
ZOOM_ACCOUNT_ID=your_account_id

PORT=4000
```